Jonas has written a small web service that returns startup settings as JSON for the Claude add-in in his company's Amazon Bedrock deployment for Microsoft Office. Two questions remain: how the add-in finds the service, and how the service can tell who is calling so that sales and finance get different trace destinations.

His service is a bootstrap endpoint for Office agents, a JSON endpoint that the organization hosts and the add-in calls at startup in direct provider deployments. Its URL is configured through `bootstrap_url`, either in the manifest URL parameters or as an Entra `extn.bootstrap_url` claim.

If an Entra ID token was acquired, the add-in passes it to the bootstrap endpoint as a Bearer authorization header. Jonas's service can authenticate the user with it, then return per-user `otlp_endpoint` and `otlp_headers` values for the custom OpenTelemetry collector. Token acquisition is enabled by `entra_sso=1` in the manifest URL parameters.